Aarash Heydari, infrastructure engineer at Perplexity, said in Anthropic's customer story: "By integrating Anthropic's most advanced Claude models with our RAG system, we've found a winning formula that helps us meet the needs of our free and paid users." RAG stands for retrieval-augmented generation. The Claude models Perplexity used then were Claude 3.5 Sonnet, Claude 3 Opus and Claude 3 Haiku.